The `supplier-quote-request` skill in Claude for Manufacturing can start from three kinds of trigger. One is a direct request to source a part. Another is an approved flag from the `root-cause-capa` skill marking a nonconformance as supplier-caused. The third is an outside process or bought-in item on a quote, which comes from `quote-build`, `rfq-to-quote` or the estimator and is given as an inquiry reference, line and operation.